**Am I right that Claude Security findings can go to our ticketing system even if it isn't Jira?**

You are. Claude Security, Anthropic's code vulnerability scanner, sends findings through webhooks to Slack, Jira, or any ticketing system. Results can also be exported as CSV or Markdown for tracking and audit. Triage decisions are preserved as well. Documented dismissals carry forward, so a decision made in Claude Security to dismiss a finding stays visible wherever the team works. Anthropic says the product is built to feed into the tools a team already uses.